The `exam-forecast` skill of the law-student plugin, in Anthropic's claude-for-legal repository, says that "Forecast is weighting, not elimination." It does not replace studying everything on the syllabus, and it warns that skipping a topic because it is historically under-represented "is how students get burned." The skill also cannot account for changes it has not been told about: if the professor shifted focus this year, for example by emphasizing a new case in lectures, the student has to report it.